# Troubleshooting: `targets.update` Does Not Exist for Claude Tag Bundles

**Applies to:** the Anthropic Python SDK, beta resource `client.beta.organization.claude_tag.bundles.targets`.

**Symptom.** Code adapted from a routine that edits a Claude Tag bundle's credentials or domains fails when it is pointed at targets:

```python
client.beta.organization.claude_tag.bundles.targets.update(
    target_id, bundle_id=bundle_id, **params
)
```

**Cause.** Bundle targets have no `update` method. The `credentials` and `domains` sub-resources of a bundle each include one, which makes the gap easy to miss, but `targets` stops at `create`, `retrieve`, `list` and `delete`.

**Diagnosis.** Look at the existing target before changing anything. `targets.retrieve(target_id, *, bundle_id)` issues GET `/v1/organizations/claude_tag/bundles/{bundle_id}/targets/{target_id}` and returns a `BetaClaudeTagBundleTarget`.

**What can be done.** Two methods on `targets` write data. One adds a target and the other removes one:

```python
targets = client.beta.organization.claude_tag.bundles.targets

existing = targets.retrieve(target_id, bundle_id=bundle_id)
added = targets.create(bundle_id, **params)
removed = targets.delete(target_id, bundle_id=bundle_id)
```

`create(bundle_id, **params)` sends POST to the collection path, `/v1/organizations/claude_tag/bundles/{bundle_id}/targets`, and `added` is a `BetaClaudeTagBundleTarget`. `delete(target_id, *, bundle_id)` sends DELETE to the single-target path that `retrieve` reads, and `removed` is a `BetaClaudeTagDeletedBundleTarget`, a separate type from the one that `create` and `retrieve` return.

**Prevention.** A shared helper that handles credentials, domains and targets together should offer its edit operation for credentials and domains only. For targets, POST is available on the collection path through `create`, while the path ending in `{target_id}` is served by GET and DELETE.